`allowedHosts` is the list used in the filtering example of the Zoom plugin's WebSockets event reference (a partner-built Claude plugin) to limit meeting events to specific hosts. The listener returns early when the event name starts with `meeting.`, the payload has a `host_id`, and that host's email is not in the list. Every other event goes to `processEvent(event)`.

```javascript
ws.on('message', (data) => {
  const event = JSON.parse(data);
  const allowedHosts = ['host1@example.com', 'host2@example.com'];
  
  if (event.event.startsWith('meeting.') && 
      event.payload.object.host_id &&
      !allowedHosts.includes(getHostEmail(event.payload.object.host_id))) {
    return; // Skip this event
  }
  
  processEvent(event);
});
```